The `/archive` action on a Claude Managed Agents (beta) environment, called as `POST /v1/environments/{id}/archive`, makes that environment read-only. An environment is the reusable configuration template from which session containers are started. Archived is a terminal state: the API offers no unarchive operation, so the environment cannot be returned to its earlier condition once the request succeeds.

```
POST /v1/environments/{id}/archive
```